Someone who wants Anthropic's plugin catalogs for a particular topic in Claude Code can look beyond the official `claude-plugins-official` marketplace. Anthropic also publishes topic-specific marketplaces, and a user brings one into Claude Code from a session with the command form `/plugin marketplace add <owner>/<repo>`. Two of these marketplaces are `anthropics/knowledge-work-plugins` and `anthropics/skills`, and the first is added like this:

```
/plugin marketplace add anthropics/knowledge-work-plugins
```